**Everyone tells me to build Claude workflows. What's the catch?**

There are two. First, a workflow, which is a predefined series of calls to Claude for a known problem, is far less flexible than an agent. It is dedicated to solving specific types of tasks, so a flow designed to summarize support tickets is built for that kind of job and not for whatever else a user might request.

Second, the user experience is generally more constrained, because you need to know the exact inputs to the flow. An agent, where Claude plans its own use of a set of basic tools, avoids both limits, but it comes with a lower successful task completion rate and is harder to test.